**Q: I assumed a Claude skill has to do exactly one thing. Do I need separate skills for every small step of a task?**

No. A Claude skill, which is a set of written instructions that Claude opens when a job matches it, can handle one step or several steps that belong together. Claude Academy's AI Fluency for Scientists (beta) course shows the range. Its action list example pulls each action, owner and due date from meeting notes. Its reviewer comments example combines related steps: splitting a decision letter into rows, numbering the comments, grouping those that ask for the same thing, and marking each by type.

When deciding what to turn into a skill, look first at the jobs you repeat most often, since those make good candidates.